**I keep adding instructions to my system prompt to fix one stubborn eval case, and nothing moves it. Should I word them more strongly?**

Stop editing the prompt for now and look at how that case is scored. When a case in a Claude app's eval fails every round, the grader (the check that marks the output right or wrong) is the first suspect. Audit it before grinding more prompt content at the case.

Graders do get things wrong, and by meaningful amounts: re-grading reduced a claimed +9-point win to +3 in one measured case. If the grader is at fault, the persistent failure is a scoring problem and your added instructions target the wrong thing. Return to the prompt once the audit shows that the failure is real.